Say an administrator archives a former colleague's scheduled deployments on Tuesday, and on Wednesday the self-hosted Claude Managed Agents server is rebuilt from Monday's data. The Tuesday archives are undone, along with any pauses made since Monday, and those timed agent runs can begin again. Pausing the recovered schedules before any server starts prevents this. The operation that carries this risk is restoring a backup.